**`CLAUDE_CODE_OAUTH_TOKEN`**

`CLAUDE_CODE_OAUTH_TOKEN` is an environment variable holding a long-lived OAuth token for Claude Code. You generate the token with:

```bash
claude setup-token
```

It is designed for CI pipelines and scripts where browser login isn't available. If you run `/login` while the variable is set, the current session switches to the new login. New sessions keep that login only after you remove the variable from your shell profile and from settings files that can set it, such as your user settings.